When an Investment Banking / M&A tear sheet runs past its two-page maximum, four things remain regardless: the prose overview of the business, revenue broken down by segment, the core financial table, and the deals that the company itself has done. S&P Global's tear-sheet skill in anthropics/financial-services finds space elsewhere. Its `ib-ma.md` file marks Business Overview, Revenue & Segment Breakdown, core Financial Summary and M&A Activity company transactions as "Never cut."